Even an engineer who deploys a Claude Enterprise MCP tunnel with Docker Compose verifies the Helm chart, because the cosign check covers the entire release and runs before every install or upgrade. The check is needed since none of Docker, Helm or Argo CD looks at signatures. Every artifact is addressed as `@<digest>`, with a digest beginning `sha256:`. The three in question, all under `us-docker.pkg.dev/anthropic-public-registry`, are `charts/tunnel`, the proxy image `images/tunnel-gateway`, and `images/tunnel-client`.